**We're switching our Java batch job over to my personal key, and the admin mentioned it's scoped to the organization. Does the code need anything beyond the new key?**

Yes, the requests also need to say which workspace they're for. When an application built on the Anthropic Java SDK authenticates with an API key that is scoped to the organization, you set the workspace ID in the `anthropic-workspace-id` request header. The rule covers both personal keys like yours and service account keys, as long as the key has organization scope.

The way you pass the key itself is unchanged: `AnthropicOkHttpClient.fromEnv()` can read it from `ANTHROPIC_API_KEY`, or you can hand it to `.apiKey(...)` on the client builder. The header is an addition to that credential, and the Java SDK offers a per-request option for selecting the workspace.